Asking "what launches are coming", "what should I know about" or "launch radar" invokes an agent in Anthropic's claude-for-legal repository, and a scheduled run is the other way to start it. The agent is launch-watcher, from the product-legal plugin. It is configured with `model: sonnet` and given five tool entries: two file tools, wildcard patterns for Jira and Linear, and one Slack messaging pattern.

```
name: launch-watcher
model: sonnet
tools: ["Read", "Write", "mcp__jira__*", "mcp__linear__*", "mcp__*__slack_send_message"]
```